Prompt caching on the Claude API, enabled in the TypeScript SDK with `cache_control: { type: "ephemeral" }`, does not discount every request. The first request is paid at full cost. Savings begin with subsequent requests, and they cover only the cached portion of the prompt, such as a large document reused in the `system` prompt. Content outside the cached portion gets no caching discount.